Can a prompt be rejected while it is still on its way to Claude? Not with the Compliance API, which looks back at records of past activity. The decision has to be made inline, in the path of the request, and Anthropic's feature for that is inference hooks. Under this arrangement, an AI security server belonging to your organization is handed each governed prompt ahead of inference and may deny it on the spot.